**Q: On Claude Opus 5.5, how much extra does a 1-hour cache write cost over a 5-minute one, and how do both compare with plain input?**

Prompt caching bills writes and reads at their own rates. These are the Claude Opus 5.5 list prices per million tokens that Anthropic used in its September 2026 cache duration measurement:

- Input: $4 USD
- 5-minute cache write: $5 USD
- 1-hour cache write: $8 USD
- Cache read: $0.20 USD
- Output: $20 USD

A 1-hour write therefore costs $3 more per million tokens than a 5-minute write and twice the input rate, while a 5-minute write costs $1 more than input. These figures apply to Claude Opus 5.5; cache read prices differ by model.